**Sending a message to a US regional Claude model on Bedrock with the `ant` CLI**

One terminal command is enough to reach Claude through the US regional endpoint (CRIS) of Amazon Bedrock's `bedrock-runtime`:

```bash
ANTHROPIC_BEDROCK_REGION=us-west-2 ant messages create --model us.anthropic.claude-opus-5-6 --max-tokens 1024 --message '{role: user, content: "Hello, world"}'
```

The `--model` flag holds the ID whose `us.` prefix asks for regional routing, `--max-tokens` caps the output at 1024 tokens, and `--message` supplies the user turn. The AWS region, `us-west-2`, comes from an environment variable set in front of the `ant` command, named `ANTHROPIC_BEDROCK_REGION`.